A developer at a field service firm sees each job pass through separate steps: someone diagnoses the fault, someone orders the parts, and someone confirms the fix. She wonders how a team building on Claude could link those steps, and which tool another team chose for it.

IFS Nexus Black, maker of the Claude-based assistant Resolve, used Anthropic's Agent SDK, a software development kit for building agents. With it the team developed agentic capabilities that can coordinate across multiple field service workflows, from initial diagnostics to parts ordering and final verification. That span matches the chain the developer has in mind, from the first look at a fault to the last check. Anthropic's customer story on IFS Nexus Black adds that possible use cases extend from the factory floor to disaster recovery efforts.